**Where outputs go and who permits cross-matter reading**

In Anthropic's employment-legal plugin, the choice of where to write an output belongs to the substantive skill producing it, which is told only which client matter's folder is active and not what to put in it. Whether reading across matters is allowed comes from the `Cross-matter context` flag, which is read and obeyed without any assessment of whether it is appropriate. Both limits describe the matter-workspace skill in the claude-for-legal repository, which neither auto-routes outputs nor rules on cross-matter access.